A live `spend_summary` comes attached to each `pending` spend limit increase request that the Spend Limits API returns. An increase request is a Claude Enterprise member's ask for a higher cap, and the summary reports that requester's current effective spend limit and period-to-date spend. Those two figures give an admin enough to approve or deny without a separate lookup. The field might be `null` when the summary could not be computed, so code that reads it should handle that case. The API serves Claude Enterprise organizations only.